Some engineering knowledge reaches Claude without anyone typing a slash command, because Claude applies it automatically whenever it is relevant to the work. That knowledge is packaged as skills. There are six of them, named `documentation`, `testing-strategy`, `tech-debt`, `system-design`, `incident-response` and `code-review`, and they ship in the engineering plugin of Anthropic's `anthropics/knowledge-work-plugins` GitHub repository.